**Q: Our products aren't the same as the other company's, so a trademark confusion triage is pointless for us, isn't it?**

Not on that ground alone. The ip-legal `infringement-triage` skill in Anthropic's claude-for-legal repository treats similarity of goods or services as an expected-source test, not a test of identity. It is also only one of eight confusion factors the skill lists for Claude to walk:

- similarity of marks (sight, sound, meaning, commercial impression)
- similarity of goods or services
- channels of trade
- consumer sophistication
- strength of the senior mark
- intent
- actual confusion
- likelihood of expansion, or "bridge-the-gap", meaning whether the zones overlap commercially

Claude flags which way each factor cuts and leaves the conclusion to an attorney.